**Are tunnel releases identified by anything besides a version?**

*For our change log I was going to write down just the version of the Claude Enterprise MCP tunnel release we deploy. I assumed that's all a release has.*

There's more to record. Releases for MCP tunnels in Claude Enterprise have digests as well as versions, so your change log can hold both. Look them up in the [Releases](https://platform.claude.com/docs/en/agents-and-tools/mcp-tunnels/claude-enterprise/releases) reference.

When the time comes to move to another release, switch to the [Migration](https://platform.claude.com/docs/en/agents-and-tools/mcp-tunnels/claude-enterprise/migration) guide. It handles upgrading a release and leaving research preview, while Releases is the place for versions and digests.